The Code with Claude session on building a proactive agent workflow with Claude Code teaches three decisions that lie behind any routine: the trigger, the context, and the steering. A routine, in the session's description, is what turns Claude Code into a proactive teammate that reads a repository and opens a pull request. The description says attendees will learn these three decisions and will also watch a routine being built end to end.